A backend engineer working on a multiplayer game server builds his tools from source with Go. He installed Anthropic's command-line tool that way, saw no errors, typed `ant`, and the shell said the command was not found.

The `ant` CLI, used to sign in to and call the Claude API, supports a source install with `go install`. It requires Go 1.26.11 or later:

```bash
go install github.com/anthropics/anthropic-cli/v2/cmd/ant@latest
```

His symptom points to where the binary lands. `go install` places it in `$(go env GOPATH)/bin`, and the shell finds it by name only when that directory is on the `PATH`. If the directory isn't already there, this adds it:

```bash
export PATH="$PATH:$(go env GOPATH)/bin"
```

With the directory on his `PATH`, he can go on to sign in with `ant auth login`.